**Full text of `AllowAnthropicCMEKCrypto` with the compartment condition**

In its workspace-limited form, the `AllowAnthropicCMEKCrypto` statement for an AWS KMS customer-managed encryption key (CMEK) reads:

```json
{
  "Sid": "AllowAnthropicCMEKCrypto",
  "Effect": "Allow",
  "Principal": {
    "AWS": "arn:aws:iam::915198916910:role/anthropic-cmek-client-us"
  },
  "Action": ["kms:Encrypt", "kms:Decrypt"],
  "Resource": "*",
  "Condition": {
    "StringEquals": {
      "kms:EncryptionContext:anthropic:org_uuid": ["<ORGANIZATION_UUID>"]
    },
    "StringEqualsIfExists": {
      "kms:EncryptionContext:anthropic:compartment_uuid": ["<COMPARTMENT_UUID>"]
    }
  }
}
```

`<ORGANIZATION_UUID>` stands for the Anthropic organization ID, and the `<COMPARTMENT_UUID>` array holds the compartment ID of every Claude workspace that uses the key. Keys already protecting data need a further statement too.